To learn whether conversation code still edits earlier turns, a developer needs the failure to be visible. On Claude Sonnet 5.6, a regular Messages API request gives a 400 error by default when content before a returned thinking block has changed. The same mismatch in a batch stays silent under default settings: no error comes back, and the affected thinking blocks can be dropped. Prefix-check testing therefore belongs outside a batch.